**`zoom` as a full-resolution view for Claude's computer use tool**

`zoom` gives Claude a full-resolution look at one region of the screen. It is a member of the `computer_toolset_20260801` toolset and helps when clicks reach the right area yet miss the target, provided it stays enabled and the application implements it. Three causes are typical of that symptom: a very small target, detail lost while downscaling a 4K+ source, and a distorted aspect ratio. Other remedies work on the image itself, namely capturing at lower DPI, cropping to the relevant region, and preserving aspect ratio during resizing.